**Q: My manager wants a risk list before we touch anything experimental on the Claude API. What can go wrong with features that we switch on through beta headers?**

Beta headers let you use experimental features and new model capabilities before they become part of the standard Claude API. Four risks belong on your list:

1. A beta feature may get breaking changes, which come with notice.
2. It may be deprecated or removed.
3. Its rate limits or pricing may differ.
4. It may not be available in every region.

You opt in by sending the beta's name in the `anthropic-beta` header of a request. Updates to beta features appear in the release notes, so someone on the team should read them for as long as you depend on a beta.